Sam, a project manager at an analytics firm, has to schedule the work of letting Claude users sign up while they add the firm's Verified remote connector. He needs the milestones and the points where the team waits on someone else.

Setting up signing in with Claude (beta) takes five steps:

1. Create the OAuth app in the Claude Console.
2. Write the sign-in code.
3. Test the connector.
4. Publish the app for review.
5. Submit the sign-in option for review.

Anthropic reviews two things, the OAuth app and the sign-in option. In this sequence the option is submitted after the app is live, so Sam plans for one review after the other. If the Claude Console offers it, the team can submit both together.